# Prompt Review: Meal Plan Generator for Claude

**Change under review:** a numbered list of quality guidelines, meaning qualities the output should have, is added to a meal plan prompt for Claude. The pattern comes from Claude Academy's Claude with Amazon Bedrock course.

```
Generate a one-day meal plan for an athlete that meets their dietary restrictions.

- Height: {prompt_inputs["height"]}
- Weight: {prompt_inputs["weight"]}
- Goal: {prompt_inputs["goal"]}
- Dietary restrictions: {prompt_inputs["restrictions"]}

Guidelines:
1. Include accurate daily calorie amount
2. Show protein, fat, and carb amounts
3. Specify when to eat each meal
4. Use only foods that fit restrictions
5. List all portion sizes in grams
6. Keep budget-friendly if mentioned
```

**Layout.** The prompt has three parts: a one-sentence task, four inputs filled in from `prompt_inputs`, and the guidelines at the end.

**Why the list belongs here.** Without it, decisions such as whether to report macronutrients or which unit to use for portions fall to Claude's interpretation. Stating them outright directs Claude toward the plan that is wanted, and this kind of specificity is one of the most effective ways to improve results.

**What such lists can cover.** Quality guidelines control attributes such as length, structure and content. In a fiction prompt those could read "keep under 1,000 words," "include a clear action that reveals the character's talent" and "include at least one supporting character." The six lines here mostly specify content. None of them limits length, so a line for that would have to be added if plan length matters.

**Evidence.** In the course's test, a baseline prompt without guidelines earned an evaluation score of 3.92. The version above scored 7.86, which is more than double.

**Verdict:** approve.